# How to Request Refresh Tokens in an MCP Client

These steps apply to a Model Context Protocol (MCP) client that uses an HTTP-based transport under the 2026-07-28 authorization specification, with either OAuth or OpenID Connect. The subject matters because access tokens can expire: an MCP server is required to validate each access token and MUST return HTTP 401 when the token is expired or invalid.

1. **Declare the grant.** Put `refresh_token` in the client's `grant_types` metadata. This is a SHOULD for any client that wants refresh tokens.

2. **Read the authorization server's metadata.** The authorization server is the party that issues tokens for the MCP server. Look at its `scopes_supported` list for `offline_access`.

3. **Add the scope if it is listed.** When `offline_access` appears there, the client MAY include it in the `scope` parameter of its authorization and token requests. The permission is conditional on that listing, and adding the scope remains optional.

4. **Handle the case where none arrives.** The authorization server keeps discretion over issuing refresh tokens, so the client MUST NOT assume it will get one, even after steps 1 to 3.

5. **Protect what you receive.** A refresh token MUST stay confidential both in transit and in storage, as OAuth 2.1 Section 4.3 specifies.

6. **Call the MCP server with the access token.** Following OAuth 2.1 Section 5, send it as a header on each HTTP request, with no exceptions for later requests:

```
Authorization: Bearer <access-token>
```

Never move the access token into the URI query string, which the specification forbids.

Implementations on the STDIO transport SHOULD NOT follow this flow and instead retrieve credentials from the environment.